Maya manages a five-person video studio. Some weeks she hires outside animators, and other weeks she takes on editing jobs herself. She would like an overview of each role, including the money, and asks what Claude can reach.

The Upwork plugin for Claude lists a dashboard tool for each account type. Clients, who hire, have `upwork__get_client_dashboard`. Freelancers, who look for work, have `upwork__get_freelancer_dashboard`, and agencies have `upwork__get_agency_dashboard`.

Financial tools appear for two of those types:

```
upwork__get_client_financials
upwork__get_freelancer_financials
```

When Maya is thinking as the person who hires animators, the client dashboard and client financials are the pair named for that role. For her own editing jobs, the freelancer dashboard and freelancer financials are the matching pair. The plugin's listing states that payments themselves stay on Upwork.